A company that wants an AI assistant to look at its subscribers, its recurring revenue or its churn can find a plugin for that work in the Claude marketplace. The plugin is ChartMogul. Its listing describes the connection as ChartMogul's MCP server and states that the server provides AI assistants with secure access to the company's customer data and subscription analytics.